**What Claude Enterprise project tags report against**

Project tags, a beta feature of Claude Enterprise announced on November 6, 2026, report spend against the codes that a finance team already uses. Anthropic names two examples of such codes: a charge code and a client-matter number. Its changelog illustration shows spend by project grouped by a tag called `cost_code`, with each cost code displayed alongside its share of spend.